**Does an MCP server still have to advertise an extension that became core?**

Not when it answers a request that declares the revision in which the feature joined the core protocol, or any newer one, once that revision has been released. For those requests the feature applies regardless of whether the extension identifier appears, so the server can skip both advertising the extension and responding with it. SEP-3392 (Extension Lifecycle, created 2026-09-25) calls that Model Context Protocol revision R, gives `2027-01-01` as an example, and labels the rule "R or later".